Before letting a new coding agent loose on a repository, Samir wants to confirm whether it can run shell commands or change files, and whether it has to ask first. The `tools` array of the Claude Managed Agents agent object shows this. It comes back from `POST /v1/agents` (beta, `anthropic-beta: managed-agents-2026-04-01`) and can hold the agent toolset (`type: "agent_toolset_20260401"`), MCP toolsets and custom tools.

The agent toolset's `configs` array has per-tool entries for tools such as `bash`, `edit`, `read` and `write`. Each entry has `type`, `name`, a boolean `enabled` and a `permission_policy`, which is always allow, always ask or auto. With the response parsed into a Python dictionary named `agent`, Samir prints them:

```python
for toolset in agent["tools"]:
    if toolset["type"] == "agent_toolset_20260401":
        for c in toolset["configs"]:
            print(c["name"], c["enabled"], c["permission_policy"])
```